**Protected Resource Metadata in the MCP Python SDK**

Protected Resource Metadata (PRM) is the document that a Model Context Protocol (MCP) client fetches from a protected server to read `authorization_servers` and `scopes_supported`. The MCP Python SDK builds this document from the server's `AuthSettings` and serves it itself. For a server whose `resource_server_url` is `http://localhost:3000/mcp`, the document is available at this path:

```text
/.well-known/oauth-protected-resource/mcp
```